**Get Bundle Repositories (Claude Tag API)**

Get Bundle Repositories reads the GitHub repository lists of a Claude Tag Bundle, a named set of instructions and access that attaches to Slack channels or workspaces. One response carries both lists, with no pagination: `repositories` for write access and `read_only_repositories` for read-only access. Each list is sorted by Unicode code point, ignoring case. A repository with write access appears only in the write access list. The Claude Tag API is in beta (header `experimental-claude-tag-2026-10-21`) and is available to Claude Enterprise organizations only.